Even a greeting such as "hi" produces a large input count in a smart-home hub's assistant. The hub describes dozens of actions to Claude, covering lights, locks, speakers, blinds and thermostats, and every request carries all of those descriptions.

The cause is that tool definitions count toward the context window in the Claude API, just like the system prompt and every message in `messages`. A long list of tools takes up room before the resident has asked for anything. The tool search tool addresses this: a request can defer tool definitions with it, which reduces the context window space that the definitions themselves consume. Prompt caching would not solve the space problem, because cached prefixes still occupy the window; caching changes the price of those tokens, not whether they count. The developer can compare the `usage` field before and after deferring to see the effect.